Classifier refusals are responses in which one of Claude's safety classifiers, the checks that run on requests and responses, declines a request. In the Messages API they have the status Available, not beta, on Amazon Bedrock, Amazon Bedrock (bedrock-runtime), Claude Platform on AWS, both the Anthropic managed and Google managed forms of Claude Models on Google Cloud, and Microsoft Foundry under either hosting, Anthropic or Azure. That shared status does not imply a shared model list, because the covered models differ from one platform to the next.